# How CloudTrail sees Claude Platform on AWS

Claude Platform on AWS is the Anthropic-operated Claude API reached through an AWS account, with AWS supplying authentication, IAM access control and billing. Its audit record comes from AWS CloudTrail, which you configure inside your own AWS account.

CloudTrail's coverage follows the path a request takes. Any request that passes through the AWS gateway can be captured. Some Claude Console pages send their requests to Anthropic directly, and since those requests never cross the gateway, CloudTrail can't record them.

Operations that cross the gateway fall into two classes. Management events are logged by default, and they cover these operations:

* workspace
* external key
* telemetry destination
* compliance
* vault
* webhook
* rate limit increase request

Data events are logged only after you explicitly configure data event logging, which adds CloudTrail charges. The class contains:

* inference
* batch
* file
* skill
* model
* user profile
* usage and cost report
* Claude Managed Agents operations, apart from vaults and webhooks

Claude Managed Agents therefore straddles the two classes. Its vault and webhook operations are Management events, and the rest of its operations are Data events. An account that has left CloudTrail at its defaults has a record of workspace operations and none of its inference calls.

Anthropic's recommendation is to log your activity on a rolling basis of at least 30 days, which lets you understand usage patterns and investigate issues. Turning logging on doesn't widen anyone's view of your content: neither AWS nor Anthropic gains access beyond what billing and service operation require.